# Design note: keybindings that depend on the Claude Code renderer

Claude Code can draw its interface with the classic renderer or with fullscreen rendering, and some keybinding actions take effect in only one of them. Anyone sharing a `~/.claude/keybindings.json` between setups should know which ones.

| Action | Default | Limited to |
| :- | :- | :- |
| `transcript:toggleShowAll` | Ctrl+E | Classic renderer |
| `historySearch:accept` | Escape, Tab | Classic inline search |
| `historySearch:cancel` | Ctrl+C | Classic inline search |
| `historySearch:execute` | Enter | Classic inline search |
| `historySearch:cycleScope` | Ctrl+S | Fullscreen rendering |

**Transcript viewer.** The `Transcript` context has two actions. `transcript:toggleShowAll` switches the display of all content on and off, and it is classic-only because the fullscreen transcript viewer offers no show-all toggle. `transcript:exit` leaves the view and is bound to q, Ctrl+C and Escape.

**History search, classic.** The search runs inline and spans prompts from every project. In the `HistorySearch` context, `historySearch:next` on Ctrl+R advances to the next match, the accept action takes the selection, the cancel action ends the search, and the execute action runs the selected command.

**History search, fullscreen.** `Ctrl+R` opens a search dialog in place of the inline search. `Ctrl+S` cycles the dialog's scope through session, project and everywhere. `Enter` or `Tab` puts the highlighted match into the prompt input, and `Esc` cancels.

Two keys change meaning as a result. Enter executes the match in the inline search but only places it in the prompt input in the dialog. Escape accepts the selection inline and cancels in the dialog.